**Zoom RTMS media type values?**

They are bitmask values that you combine with bitwise OR. The RTMS media-types reference in the partner-built Zoom plugin for Claude (anthropics/knowledge-work-plugins) lists them with their event names:

| Type | Value | Event | Data |
|---|---|---|---|
| Audio | 1 | `audio` | PCM audio samples |
| Video | 2 | `video` | H.264 encoded frames |
| Screen Share | 4 | `sharescreen` | Separate from video |
| Transcript | 8 | `transcript` | Real-time speech-to-text |
| Chat | 16 | `chat` | In-meeting chat messages |
| All | 32 | all events | All media types |

Screen share has its own value and event, distinct from video. The value 32 stands for all media types and covers all events.